One route to encrypting Claude Platform data with your own key runs through a beta offering, so a team choosing that route should know its status and which terms apply. The terms come from the customer's agreement with Anthropic, and examples include the Service Specific Terms, the Commercial Terms of Service and the Internal use only terms. The beta offering is Enterprise Frontier Safeguards (EFS), which can give an organization access to customer-managed keys (CMEK).